**I've been using Claude Code for a while and just heard it can run a huge number of agents at once. I assume I have to write the script that coordinates them myself. Is that right?**

No, Claude writes it. The feature is called dynamic workflows, and Anthropic announced it as a research preview on May 28, 2026. According to Anthropic's changelog, Claude Code produces its own orchestration script, which is the script that coordinates the work. It then fans the big job out to subagents, the additional agents that take on parts of it. Anywhere from tens to hundreds of subagents run in parallel, all inside a single session. Claude Code also checks the results first, before anything reaches you.